Aura Intelligence is a small software company based in North America. Its product is an AI-driven platform for Organizational Decision Intelligence, abbreviated ODI. According to Anthropic's customer case study, Aura uses Claude in Amazon Bedrock to transform billions of workforce data points into a foundation for decision-making. The platform delivers insights for critical business decisions to three kinds of clients: management consulting firms, private equity firms and hedge funds.